**One sign-in for Claude Desktop configuration and inference**

Users can sign in once for both the configuration fetch and inference in Claude Desktop, provided the two share an origin. Getting there requires that the bootstrap server (the organization's HTTPS configuration endpoint), or the gateway it fronts, supports RFC 8414 discovery together with the RFC 8628 device-code grant. The MDM profile then carries `bootstrapUrl` and no other authentication key. The mode's name is "Bootstrap server as authorization server (device code)".